Priya owns a print shop that keeps its books in Zoho Books and takes payments through Square. She worries that a business assistant will favor bigger brands and treat hers as second choice.

In Anthropic's Small Business plugin, the requirements that open a skill's connected path, called gates, are categories rather than vendors. According to its connector map, a ledger is any of MYOB, NetSuite, QuickBooks, Xero or Zoho Books. A payments connector is any of PayPal, Square or Stripe. A CRM is any of HubSpot, Monday.com, Salesforce or Zoho CRM. A storefront is Shopify or Square, the connectors that hold orders and stock. None ranks above another, and vendor lists are alphabetical. Where a row says "a ledger," Priya's Zoho Books opens the gate. Capability limits appear in footnotes, stated as what each connector holds, not as a ranking.